**Q: Turned on the Resumable Messages beta for our Claude research agent. Continuing a paused web search now sometimes yields a 400. What changed?**

The way you continue changed. Normally, a long web search turn that returns `stop_reason: "pause_turn"` resumes when you send the paused assistant message back unchanged. Once a request enables Resumable Messages, which are in beta, you continue the `pause_turn` response with its resumption token. A continuation request that has Resumable Messages enabled but carries no token can return a 400 error, so check that yours includes it.

Watch your search limit as well. When you resume with a resumption token, `max_uses` on the web search tool applies to each request, not to the whole turn, so the turn can make more calls than `max_uses`.